**Telling which of several documents Claude cited**

Providing Claude with more than one document raises the question of which one supports a given statement. Citations in the Claude API, the records linking claims to source passages, include this information. To determine which of the supplied documents is being referenced, read `document_index`. To get the readable name that you gave the document when building its block, such as `earth_article`, read `document_title`.